A controller at a small software company has just loaded her firm's wallets into TRES Finance and pulled their on-chain data. Before she builds anything on those numbers, she wants proof that the balances match an outside source.

The `tres-onboarding` skill in the TRES Finance plugin for Claude Code handles this in Step 3, Validate Balances. The onboarding skill has no low-level logic of its own, so it invokes a dedicated skill, `tres-asset-balance-validation`. That skill compares TRES balances against DeBank for EVM wallets and generates a discrepancy report. Claude is told to review any issues in the report with her before moving on to reconciliation.

The DeBank comparison applies to EVM wallets. If the entity she is onboarding has none, she can skip Step 3.